**Bug, feature, improvement or MCP issue?**

When the TRES MCP sends back wrong data, omits fields or acts unexpectedly, the feedback counts as an MCP / data issue. Something that works but has weak UX, formatting, flow or performance is an improvement, while a capability that is missing entirely is a feature request. Breakage, errors and wrong results are logged as a bug report. These definitions come from `tres-request-skill-update`, the feedback skill in the TRES Finance plugin for Claude Code.